`KeyError: ''` crashed a progress tracker for an agent that drafts release notes for a mobile app, but only when someone cancelled early. The tracker kept a dictionary of review start events by ID and looked one up whenever a review ended.

The cause is a special case in Claude Managed Agents (beta) outcomes, where a grader scores the agent's work against a rubric sent in `user.define_outcome`. A `user.interrupt` during an active outcome emits `span.outcome_evaluation_end` with `result: "interrupted"` (unless the session is paused at its budget, where the interrupt is accepted and ignored). If evaluation hadn't started, `outcome_evaluation_start_id` is an empty string instead of an event ID. Client code must check it before using it as a lookup key. In Python, with the event's JSON as a dictionary:

```python
def find_start(event, starts):
    start_id = event["outcome_evaluation_start_id"]
    if not start_id:
        return None  # interrupted before grading began
    return starts[start_id]
```